**To pause a plugin for a while, I have to delete its .local.md settings file, don't I?**

Not if the plugin has an enabled flag. The plugin-settings reference in the plugin-dev toolkit for Claude Code recommends an `enabled` field in the YAML frontmatter of a `.claude/plugin-name.local.md` file for explicit control:

```yaml
enabled: true
```

Its stated reason is that the flag allows temporary deactivation without deleting the file. The hook script has to respect the field. In the multi-agent-swarm plugin, for example, the hook reads the value into `ENABLED` and exits when it is anything other than `true`:

```bash
if [[ "$ENABLED" != "true" ]]; then
  exit 0
fi
```